**When an SSH Code session needs a launcher for its AWS files**

Two situations call for a launcher when Claude Desktop on 3P, the third-party inference deployment, runs Code sessions over SSH. The first is an AWS config folder that lies outside the home folder on the local computer. The second is an unset `inferenceBedrockProfile` combined with `~/.aws`: an unset profile name means the `default` profile, which is never taken from `~/.aws`. Otherwise the session finds its AWS files in the matching folder beneath the user's home folder on the host, the folder named by `inferenceBedrockAwsDir`.